**Q: How does the product-legal triage skill treat questions about training or fine-tuning a model on company data?**

As traps, in both cases. The `is-this-a-problem` skill in Anthropic's anthropics/claude-for-legal repository flags "Can we train on this data?" because usage rights for the original collection purpose may not extend to training. It has Claude ask what users were told when the data was collected and which jurisdictions they are in, then research the notice or consent given at collection. "We're just fine-tuning on our data" gets its own entry, since the skill holds that training data rights, output IP and vendor obligations all change. Claude is to ask what is in the training data and whether any of it is customer or employee data, and to route the question here:

```
/ai-governance-legal:vendor-ai-review
```